**A colleague insists that the URL string in an old message must never change, so we'd need links that outlive the whole Claude conversation. Ours are signed and short-lived. Is she right?**

She has the general rule right but this case wrong. On Claude models with preserved thinking, editing an earlier message can invalidate later thinking and fail the prefix check. For a file sent by URL, though, what the Claude API compares is the bytes it fetched. A freshly signed URL that serves the same file is therefore a safe replacement for an expired one.

The condition is that the file really is the same. Where the content behind a URL can change, use a `file_id` or base64 starting with the first request.